**Showing product mix as a pie with percentages**

A product mix on a company profile slide can be drawn as a pie with percentages, a legend and chosen slice colors. In PptxGenJS that means passing `pptx.charts.PIE` to `slide.addChart()` with options such as these:

```javascript
showPercent: true, showLegend: true, legendPos: 'r',
dataLabelFontSize: 10, legendFontSize: 10,
chartColors: ['FF6B35', '2C2C2C', '4A4A4A'],
title: 'Revenue Mix FY24'
```

The `chartColors` array holds hex codes that color the slices, while `legendPos: 'r'` sets the legend's position. These settings are the pie example given in fsi-strip-profile, a skill for investment banking company profiles within the investment-banking plugin of Anthropic's anthropics/financial-services repository.